Label error means that some of an eval's ground-truth labels, the expected answers used for scoring, are wrong. It caps the accuracy that a Claude eval can measure, for reasons that have nothing to do with the model. Popularity is no protection, since widely used benchmarks routinely carry a meaningful amount of it. The check is to sample ten cases and re-derive their expected answers independently.